**Serving a Ruby MCP server over standard input and output**

Creating a server object with the MCP Ruby SDK is followed by one more step to run it over stdio (standard input and output): the Model Context Protocol (MCP) server gets wrapped in a transport, and that transport gets opened. The class for the wrapping is `MCP::Server::Transports::StdioTransport`, and the method that follows is `open`. The full ending of the tutorial's weather server reads:

```ruby
server = MCP::Server.new(
  name: "weather",
  version: "1.0.0",
  tools: [GetAlerts, GetForecast],
  capabilities: { tools: {} }
)

transport = MCP::Server::Transports::StdioTransport.new(server)
transport.open
```